# Design note: retries and duplicate responses to a Safety Case

**Context.** Our service submits the team's findings on Safety Cases through Anthropic's Safety Cases API. The API is in beta on every model. It covers the Messages API on the Claude API, Claude Platform on AWS, and Claude Models on Google Cloud (Anthropic managed).

**The rule we design around.** Anthropic counts only the first response to a Safety Case. A response can arrive through the API or as a file, and whichever comes first is the one that counts. Because responding closes the Safety Case, a later request can't replace it.

**Retry policy.** If a request's outcome is unknown, for example after a dropped connection, the service resends exactly the same response. An identical repeat returns 200 and alters nothing. To make that possible, we store the response body before the first attempt and replay the stored copy. Rebuilding it from notes that a reviewer may have edited could yield a different response.

**Success check.** We mark our record as delivered when a 200 returns the closed Safety Case with `status.reason.type` equal to `responded`. That value confirms receipt by Anthropic.

**Handling `case_closed`.** A valid response that differs from the first one, sent to a closed Safety Case, gets a 400 error whose `error.details.error_code` is `case_closed`. The service does not retry on that code. It alerts a reviewer, who checks whether a teammate already answered through the API or by file.